Two kinds of traffic reach a developer's infrastructure when an MCP App runs in Claude on iOS, and they leave from different places. MCP tool calls pass through Claude's backend as a proxy, so they arrive from Anthropic's published IP ranges. Bundle downloads, image loads, and client-side calls to the developer's own API go out straight from the user's device. That second group is the one hit by WebKit's omission of the `Referer` header on cross-origin subresource requests.